**Embedding a single chunk with VoyageAI in Python**

To turn one text chunk into a list of floating-point numbers for a retrieval-augmented generation (RAG) pipeline on the Claude API, hand the text to the VoyageAI client's `embed` method inside a list, as `[text]`, and take the first item of `result.embeddings`. Packaged as a function that defaults to the `voyage-3-large` model and the `"query"` input type, this becomes `generate_embedding`:

```python
from dotenv import load_dotenv
import voyageai

load_dotenv()
client = voyageai.Client()

def generate_embedding(text, model="voyage-3-large", input_type="query"):
    result = client.embed([text], model=model, input_type=input_type)
    return result.embeddings[0]
```